Letting someone create an account in your product at the moment they add your connector in Claude requires Anthropic's involvement. You ask for the **Continue with Claude** dialog box to be enabled on your listing, Anthropic reviews the connector, and only after that does the dialog box get turned on. Weigh the prerelease status first: the software might not suit production use, and its endpoints, parameters and behavior can change. This capability is named sign-up from your connector, and it's part of the Signing in with Claude Beta Service.